**Code review: script that registers a federation issuer with the Claude API**

The change adds a curl call to Create Federation Issuer, `POST /v1/organizations/federation_issuers`, which registers an OIDC issuer for workload identity federation.

```bash
curl https://api.anthropic.com/v1/organizations/federation_issuers \
    -H 'Content-Type: application/json' \
    -H 'anthropic-version: 2026-10-21' \
    -H "Authorization: Bearer $ANTHROPIC_API_KEY" \
    -d '{
          "issuer_url": "https://token.actions.githubusercontent.com",
          "name": "github-actions"
        }'
```

**Comment 1 (blocking): credential.** The commit message says that `ANTHROPIC_API_KEY` will hold our Admin API key. This endpoint refuses Admin API keys. Whatever the variable is named, the bearer value has to be an OAuth access token with the `org:admin` scope, from `ant auth login --scope org:admin` or a workload identity federation rule.

**Comment 2 (fine): headers.** Authentication goes in `Authorization: Bearer`, and the request also declares `Content-Type: application/json` and `anthropic-version: 2026-10-21`. No change is needed.

**Comment 3 (fine): body.** Sending just `issuer_url` and `name` is a valid minimal request. With `jwks` omitted, signing keys are resolved through OIDC discovery and the response shows `jwks.type` as `"discovery"`. With `check_jti` omitted, it comes back `true`, so replay protection covers tokens that have a `jti` claim. Discovery without `discovery_base` needs the issuer URL to be publicly reachable over HTTPS.

**Comment 4 (blocking): failures are ignored.** The script never examines the response. Please capture the status and body, and log `error.details.error_code`, the field that carries endpoint-specific codes. The one code specific to this endpoint is `sandbox_egress_restricted`, which arrives with HTTP status 403.